Claude Academy's AI Capabilities and Limitations course builds its mental model of the machine on four core properties of generative AI. They are Next Token Prediction, knowledge, working memory, and steerability. These are the machine properties that the course describes, as distinct from the human competencies covered by the AI Fluency Framework (the 4Ds).